A caller asks a voice assistant running on the Claude API to look up an order, and the assistant begins a tool call. From the caller's side the line goes quiet. The application can cover that quiet itself by speaking a few words, such as "One moment while I check," at the point the tool call starts. The wait is about as long as before but it is no longer silent. This short line, triggered by the application, is called a holding phrase.